An organization or role can have access overrides for individual models, covering whether members may select a model and how high an effort level they may choose for it. In Claude's compliance activity feed (`GET /v1/compliance/activities`), these overrides appear on `org_model_default_updated` records in the array `model_access`. Within an entry, `api_name` names the model, `enabled` says whether it is selectable, and the optional `max_effort_level` string holds the cap when there is one. If the organization or role has no overrides configured, the record omits `model_access`.